Olu, a security engineer at a payments startup, finds this line in the deployed Claude Code policy and fears the lock has been off all week:

```json
{
  "allowManagedPermissionRulesOnly": "yes"
}
```

On Claude Code v2.1.282 or later, the lock held. Top-level managed settings keys with a single restrictive value, such as `allowManagedPermissionRulesOnly`, `disableAutoMode`, and `skipDangerousModePermissionPrompt`, fail closed: an unreadable value reads as the restrictive one until someone fixes it. The report says the key `was present but invalid` and names the value in use.

Some values don't fail closed. A `null` removes the key. The strings `"true"` and `"false"` read as those Booleans, with a `/status` notice asking to drop the quotes. `disableAllHooks` is separate: in deployed settings, an invalid value, quoted Booleans included, is dropped with a warning.